Subscribing an endpoint to `external_key.failed` and `external_key.recovered` gives a Claude API organization notice of changes in its customer-managed encryption keys (CMEK), known as external keys in the Admin API. The first event means your key management service (KMS) keeps refusing Anthropic's use of a key. The second means that, after the failure event, the key worked when Anthropic used it again. These organization webhooks (beta) can miss events, so also alert on the Messages API errors `cmek_key_disabled`, `cmek_key_network_blocked` and `cmek_key_unreachable`, and catch up on missed events at a regular interval.